**How do I see what each Claude Enterprise user cost us last month, per product, in Python?**

Use the cost endpoint of the beta Usage and Cost Analytics API, filtered to user actors and grouped by `actor` and `product`:

```python
client = anthropic.Anthropic()

rows = client.beta.organization.analytics.cost.list(
    starting_at="2026-09-01T00:00:00Z",
    ending_at="2026-10-01T00:00:00Z",
    actor_types=["user_actor"],
    group_by=["actor", "product"],
    limit=100,
)

for row in rows:
    actor = row.group.actor
    if actor is not None and actor.type == "user_actor":
        print(f"{actor.user_id} {row.group.product}: {row.cost.amount}")
```

The `if` check confirms that the actor exists and is a user before `user_id` is read. When porting from the legacy `client.beta.organization.analytics.user_cost_report.list(...)`, note the new nesting: that method put `row.actor.user_id` and `row.amount` on the row itself, whereas here they are `row.group.actor.user_id` and `row.cost.amount`.